A developer building a bedtime-story app in TypeScript notices that children stare at a blank screen until the whole story has been written. She wants to receive the story in pieces while it is being produced.

The Claude API TypeScript SDK handles this with streaming. Calling `client.messages.stream()` with `model`, `max_tokens` and `messages` starts a streaming request and returns a stream object. That object is read with `for await (const event of stream)`, which hands over one event per pass through the loop, so the app can act on each piece of the response as it comes in.

```typescript
import Anthropic from "@anthropic-ai/sdk";

const client = new Anthropic();

const stream = client.messages.stream({
  model: "claude-opus-5-6",
  max_tokens: 64000,
  messages: [{ role: "user", content: "Write a story" }],
});

for await (const event of stream) {
  console.log(event.type);
}
```

This loop only logs each event's type; the app's display logic goes in its place.